Sometimes an existing slide element has a property that the python-pptx library doesn't expose, a table already built with python-pptx needs its cell formatting fine-tuned, or a specific shape property is missing from the python-pptx API. These three situations are the only ones in which the Pitch Agent's pitch-deck skill calls for working on the markup itself. The PowerPoint XML Reference in the anthropics/financial-services repository lists them under the heading "Use direct XML editing only for".